Kwame is filling in the published description of his company's ticketing MCP server, which runs over HTTP. He has drafted a list with every permission the system knows, including the administrative ones, and wonders whether that is right.

In MCP authorization (specification version 2026-07-28), that list is the `scopes_supported` field of the Protected Resource Metadata document, and it is intended to represent the minimal set of scopes necessary for basic functionality. Additional scopes are requested incrementally through the step-up authorization flow, where the client re-authorizes after the server challenges it for more. The size of the list matters: when the initial 401 response has no `scope` parameter in `WWW-Authenticate`, clients SHOULD request all scopes in `scopes_supported`. Kwame should trim the field to what basic use requires and leave the rest to step-up.